Litigators testing a brief-digest app have one complaint: the summaries read well, but nobody can tell where a given legal point came from. To trust a sentence, they reread the whole brief, which cancels the time saved.

For legal summarization with Claude, the developer can address this in the prompt. Claude can be prompted to include accurate citations for all referenced legal points in a summary. With those citations in place, legal professionals can review the summarized information and verify it more easily. Proper attribution and citation are crucial in legal summaries, because they support credibility and compliance with legal standards. The developer therefore adds an instruction asking Claude to cite every legal point that it references. A need for precise citations is among the key indicators that an LLM such as Claude suits the job.